The `Report:` line that Claude Code's `claude plugin eval` prints after the summary table gives the local path of the HTML report, under a timestamped folder in `evals/results/`. A `Published:` line with a claude.ai URL follows only when your account can publish reports. Pass `--no-publish` to keep the report local.

```text
Report: /Users/you/my-plugin/evals/results/2026-09-10T17-02-11-482Z/report.html
Published: https://claude.ai/... · keep local next time with --no-publish
```